**Q: Our infra team may flip us from the Anthropic managed Claude offering on Google Cloud to the Google managed one. Should I worry about our effort-lowering system messages?**

Model support stays the same. Claude Models on Google Cloud lists per-message effort in beta through the Messages API for both options, and each one matches the Claude API's ten models: Claude Fable 5.2, Mythos 5.2, Fable 5.1, Mythos 5.1, Opus 5.6, Opus 5.5, Opus 5, Sonnet 5.6, Sonnet 5.5 and Haiku 5.5.

Per-message effort is the feature you're describing: a `role: "system"` message with empty `content` and a new level in `output_config.effort`. Keep sending the `mid-conversation-output-config-2026-07-01` beta header after the switch, since the request fails with a 400 error without it.